How does a bike-share operator know that its rider-help chatbot's data is landing in the company's own S3 bucket? Its developer has saved the workspace settings and wants evidence before launch.

For Enterprise Frontier Safeguards (EFS, in beta) on Claude Platform on AWS, the check is a short test:

1. Send test requests with no sensitive data to the workspace.
2. Watch the bucket selected under **Sealed Safety Data storage**. Sealed Safety Data means prompts, responses and model reasoning, encrypted in Anthropic's format.
3. Look for new objects under `slab/` or `safeguards-data/slab/`. They appear once the bucket selection takes effect.
4. Wait 10 minutes after the first new object, then send real traffic.

Until the selection takes effect, this data might go to Anthropic-managed storage. If another workspace already sends data to the bucket, new objects prove nothing, so ask your Anthropic account team before sending real traffic.